**`ToolError` for out-of-bounds points**

`ToolError` is the exception a beta computer toolset driver raises to refuse a call from Claude's computer use tool. Python code imports it from `anthropic.tools`, and TypeScript code from `@anthropic-ai/sdk/helpers/beta/toolsets`. One use is a point that falls outside the screenshot: reject it with a message that gives the point and the screenshot size. Shifting the point into range is the wrong fix, since the click would land somewhere Claude never picked.

```python
from anthropic.tools import ToolError

# x, y: the point received; width, height: e.g. 1280, 720
if not (0 <= x < width and 0 <= y < height):
    raise ToolError(f"[{x}, {y}] is outside the {width}x{height} screenshot")
```